A small agency owner had already linked his work tools to Claude and let it take actions for him. His complaint was that he wanted to watch the work as it happened and join in.

MCP Apps, which Anthropic brought to Claude on January 26, 2026, addresses this. Before that date, Claude already connected to users' tools and took actions on their behalf. With MCP Apps, those tools show up as interactive connectors right in the conversation, so the user can see what is happening and collaborate in real time. For the agency owner, a Slack message now appears in a formatted preview that he can edit and review before posting, and a Canva deck's branding and design can be customized in real time.